**Q: `gcloud` throws TLS verification errors inside the Claude Code sandbox on macOS. I don't run any intercepting proxy. Should I flip `enableWeakerNetworkIsolation`?**

No. With no MITM proxy in the picture, add the failing tools to the `excludedCommands` setting so they run outside the sandbox. That advice covers Go-based tools such as `gh`, `gcloud`, and `terraform`.

`sandbox.enableWeakerNetworkIsolation` is meant for a different case: using `network.httpProxyPort` with a MITM proxy and a custom CA. It lets sandboxed commands on macOS reach the system TLS trust service, `com.apple.trustd.agent`, and in doing so it opens a potential data exfiltration path. Since you have no such proxy, leave it at its default of `false`.